**Telemetry networking changes in Claude Code, September to October 2025**

HTTP-based OpenTelemetry exporters in Claude Code gained mTLS support on September 26, 2025, in version 1.0.126, the release that also turned on `/context` for Bedrock and Vertex users. Proxy support for OpenTelemetry followed on October 15, 2025, when version 2.0.17 began honoring `HTTP_PROXY` and `HTTPS_PROXY`. To stop Claude Code from fetching release notes, 2.0.17 folded that behavior into an existing variable, `CLAUDE_CODE_DISABLE_NONESSENTIAL_TRAFFIC`.